Planning for adaptive thinking on the Claude API, where Claude decides per request how much to reason, involves two patterns. First, at `high` effort and above, Claude is more likely to use all of `max_tokens`, so that output limit needs room. Second, thinking per request tends to drop as a conversation grows. A hard turn that comes late should be steered from the prompt, for example by ending the user message with:

```text
Please think hard before responding.
```